`anthropic-beta: ce-connectors-2026-09-16` is the beta header that the Claude API requires on every request to Get Connector (`GET /v1/organizations/connectors/{connector_id}`). Leaving it out produces a `404`, exactly as if the endpoint did not exist. Get Connector belongs to the beta Connectors API, which serves Claude Enterprise organizations only, not Claude Platform (Claude Console) organizations or those with HIPAA readiness enabled. In curl the header is passed like this:

```bash
-H 'anthropic-beta: ce-connectors-2026-09-16'
```